**Q: Did anyone actually try the Claude Code Migration Kit before it was published, or is it just a pile of untested prompts?**

A: It was tried. The Claude Code Migration Kit, in the GitHub repository anthropics/code-migration-kit-with-claude-code, is a starter kit of prompts, templates and scripts for large-scale language migrations with Claude Code. Its prompts and scripts were dogfooded before publishing, and the file RUN-NOTES.md keeps the record of those test runs. The file calls itself "the receipts: what ran, what broke, what changed because of it." Run 1 was a Python to TypeScript port on 2026-06-10, and Run 2 was a C to Rust port on 2026-06-11. The notes describe each run's target, its result and what the process caught.